# How to start a first session on the self-hosted Managed Agents quickstart stack

These steps assume a running self-hosted Claude Managed Agents server from the quickstart stack, an agent already created on it, the `ant` CLI, and the Python SDK.

**1. Open a terminal just for this server.** Keep Claude Code and `docker compose` out of it, since both read the variables you are about to set.

**2. Export the address and key.** Change to the directory that contains `.env`, then run:

```bash
export ANTHROPIC_BASE_URL=http://127.0.0.1:8400
export ANTHROPIC_API_KEY=$(grep '^CMA_SERVER__API_KEY=' .env | cut -d= -f2)
```

A Kubernetes deployment uses the same two variables and needs its port-forward left running.

**3. Find the environment ID.** Run `ant beta:environments list` and take the ID listed for `compose-sandbox`, the environment that the quickstart stack creates. Export it with your agent's ID, replacing these examples:

```bash
export AGENT_ID=agent_011CYm1BLqPXpQRk5khsSXrs
export ENVIRONMENT_ID=env_01595EKxaaTTGwwY3kyXdtbs
```

**4. Create the session with its first message.** The `initial_events` parameter lets one request do both:

```python
import os

from anthropic import Anthropic

client = Anthropic()

session = client.beta.sessions.create(
    agent=os.environ["AGENT_ID"],
    environment_id=os.environ["ENVIRONMENT_ID"],
    initial_events=[
        {
            "type": "user.message",
            "content": [
                {"type": "text", "text": "List the files in the working directory."}
            ],
        },
    ],
)
print(session.id)
```

The printed ID begins with `sesn_`, and the agent begins working immediately.

**5. Watch it run.** Pass your session's ID to the CLI to follow it in the terminal:

```bash
ant beta:sessions connect sesn_011CZkZAtmR3yMPDzynEDxu7
```

In a browser, open the server's console, select **Sessions**, and pick the session. This session was started with the server API key, so only administrators see it there.